**The `redirectPort` field of `inferenceVertexWorkforceOidc`**

`redirectPort` is a field of the `inferenceVertexWorkforceOidc` key in Claude Desktop on 3P with Google Cloud's Agent Platform (formerly Vertex AI). It fixes the port of the loopback redirect used in Workforce Identity sign-in, which the operating system otherwise chooses on each sign-in. Set it when your identity provider requires an exact registered redirect URI, as Okta and PingFederate do. Then register the resulting URI exactly; with port 53180, for example, that URI is `http://127.0.0.1:53180/callback`.